**Q: What can I actually do with memories through the Amazon Bedrock version of the Claude API?**

The Memories (Amazon Bedrock) beta API reference on the Claude platform docs lists five operations on the memories inside a memory store: Create a Memory, List Memories, Retrieve a Memory, Update a Memory and Delete a Memory. Every one of them uses a path that begins with `/anthropic/v1/memory_stores/{memory_store_id}/memories`, where `{memory_store_id}` identifies the memory store.

Two operations, create and list, use that path as it stands. The other three, retrieve, update and delete, act on a single memory and add `/{memory_id}` to the end. Create and update are POST requests, list and retrieve are GET requests, and delete is a DELETE request.